**My Zoom Team Chat integration runs fine on my laptop and breaks once I deploy it. Where should I look first?**

The deployment troubleshooting guide in the team-chat skill of the Zoom plugin, a partner-built Claude plugin in Anthropic's knowledge-work-plugins repository, names four causes for a Team Chat integration that works locally but fails in production. The first is a DNS or HTTPS misconfiguration. The second is that your environment blocks outbound calls. The third is that environment variables or secrets are missing. The fourth is that the wrong env file gets loaded at runtime, which the guide associates with split setups that have more than one `.env` file. Check all four on the production side: name resolution and HTTPS, outbound network access, the variables and secrets that are present, and the file that supplied them.